A summary saying "line 1 is C2" does not count as the RFQ intake form, because both the estimator and the `quote-build` skill check individual fields, and an unprinted field goes unchecked. Claude must therefore follow the summary with the form itself under its true field names, for example `geometry_path: C2`, plus a `reading_basis` and `source_ref` for every tolerance. The layout is a table of field, value, source and reading basis rather than YAML. This requirement is made by the `customer-inquiry-intake` skill in Anthropic's Claude for Manufacturing plugin.